**Is there any way around the required-field check in the Anthropic Java SDK's builders? And would streaming treat the result the same way?**

There is a way, with limits. Normally `build()` throws an `IllegalStateException` when a required body parameter or property is unset. Passing `JsonMissing.of()` to that parameter's builder method forcibly omits it:

```java
import com.anthropic.core.JsonMissing;

MessageCreateParams params = MessageCreateParams.builder()
    .maxTokens(1024L)
    .model(Model.CLAUDE_OPUS_5_6)
    .messages(JsonMissing.of())
    .build();
```

Streaming handles this request differently. With `messages` omitted, `create()` gets an error from the Claude API, whereas `createStreaming()` throws an exception.

Only some required parameters can be dropped like this. On a Messages request, omitting `model` or `maxTokens` makes both `create()` and `createStreaming()` throw an exception.